**An expired Claude project takes its contents with it**

Chats held in a project, and the artifacts in that project, disappear together with the project when its storage time runs out. There is no way to restore them afterward. Organizations on the Claude Enterprise plan see this outcome when an Owner or Primary Owner has set a project retention period through the custom data retention controls and a project goes that long without an update.